**What learners build in AI Fluency for Scientists (beta)**

The Claude Academy course AI Fluency for Scientists (beta) has learners build three things. The first is a workspace where Claude already knows their research, so they stop explaining it. The second is an agent that finds the new papers in their field and reports to them every week. The third is a five-task benchmark that shows whether a new model is better at their work.